**The `snapshot` field on the Agent SDK system prompt**

`snapshot` controls system prompt recording, the default in which Claude Code reuses a session's first system prompt until compaction. Set to false on the object form of the prompt, it makes Claude Code rebuild the prompt on every request, so each wording edit reaches a resumed session.

```typescript
systemPrompt: {
  type: "preset",
  preset: "claude_code",
  append: "Label issues by component and severity.",
  snapshot: false
}
```

The field exists on the preset and custom forms of `systemPrompt` (TypeScript) and `system_prompt` (Python). It requires `@anthropic-ai/claude-agent-sdk` v0.3.257 or later, or `claude-agent-sdk` v0.2.153 or later. Keep recording on in production.